The Enterprise Admin Console for Claude Desktop stores two things about plugins: marketplace locations and installation settings. It doesn't store plugin or skill content, so Anthropic doesn't hold that content. It stays in the organization's own repositories or on devices. Once Claude reads plugin or skill content, that content becomes part of the conversation, which goes to the organization's inference provider.